An active Virtual Agent license, a campaign or entry ID that both exists and is published, and a correct API key with the right environment (`us01` or `eu01`) are the first things to confirm in a Zoom Virtual Agent integration. These checks come ahead of any browser, lifecycle or native bridge checks. They make up the opening step, titled "Credentials and Product Access", of the Zoom plugin's Virtual Agent 5-Minute Runbook in Anthropic's anthropics/knowledge-work-plugins repository.